Calling the token counting API is a pre-flight step on Claude Platform: it gives an estimate of how many tokens your messages will use before they go to Claude. Its role in context management is to help you stay inside the context window, the limit on conversation history plus new output, which is up to 1M tokens depending on the model. Knowing the estimate in advance helps you avoid the 400 `invalid_request_error` ("prompt is too long") that every model returns when the input alone is too big.